Suppose a data center manager at a Fortune 100 company wants to know where his new equipment gets set up before it arrives, and whether the builder has tested its AI ideas on itself. For World Wide Technology (WWT), Anthropic's case study answers both. Much of the infrastructure WWT builds for Fortune 100 companies, hyperscalers and major telecom carriers is configured in WWT's integration centers before it ships. Every project starts earlier, though, with a deal WWT must win, and Claude helps WWT's teams prepare the quotes and research behind those deals. WWT describes its role as "customer zero" for Claude, meaning it proves each use inside its own business before carrying that experience to customers.